**Q: Easiest way to turn on Claude prompt caching without picking blocks by hand?**

Pass `cache_control` at the top level of your `messages.create()` call instead of attaching it to a specific content block. The Claude API then positions the breakpoint, the marker where the cached prefix ends, on the last cacheable block for you.

A cache setting for the default 5-minute lifetime looks like this:

```json
"cache_control": {"type": "ephemeral"}
```

This automatic placement is the simplest option as long as you don't need fine-grained control. If you need the breakpoint somewhere specific, such as the end of a shared preamble followed by a question that varies, set `cache_control` on that block yourself.